**So a Claude Cowork plugin is basically a ready-made kit for a particular role, and it saves me from briefing Claude on my team's process each time. Have I got that right?**

Yes. Anthropic's Claude Cowork product guide describes a plugin as "a pre-built toolkit for a role or workflow." It replaces two repeated chores: wiring up connectors (integrations with other apps) one at a time, and re-explaining how your team works at the start of every session. Once you install the plugin, Claude knows the vocabulary your workflow uses, the steps it follows, and the outputs it is expected to produce.